**Q: Before I wire this into a module, what information do I actually get for each group when I read groups with Anthropic's Terraform provider?**

Each entry in the `items` list of the `anthropic_rbac_groups` data source has six attributes, and all of them are read-only:

- `id` (String): the ID of the RBAC (role-based access control) Group.
- `name` (String): the group's name.
- `role_ids` (List of String): the RBAC Role IDs attached to the group.
- `source_type` (String): how the group was created, either `"direct"` or `"scim"`.
- `created_at` (String): an RFC 3339 timestamp of the group's creation.
- `updated_at` (String): an RFC 3339 timestamp of its last update.

The provider, `anthropics/anthropic`, is in public beta, so breaking changes may require updates to your module.